**Q: I'm building `benchmark.json` by hand for a skill-creator eval. I assume there's a fixed schema and that the with-skill results go ahead of the baseline?**

Both assumptions hold. The skill-creator skill in Anthropic's claude-plugins-official repository normally produces `benchmark.json` with its aggregation script, `scripts.aggregate_benchmark`. For a manually generated file, it points to `references/schemas.md`, which gives the exact schema that the eval viewer expects. On ordering, the instruction is: "Put each with_skill version before its baseline counterpart." The with_skill version is the run that had access to the skill. The baseline is the same prompt run with no skill when a new skill is being created, or with the old version when an existing skill is being improved.